Halfway through a large refactor in Claude Code, Olu realizes that the job will run for a long time and that he left the pricier speed setting on. Several subagents are working on parts of the task, and he doesn't want to wait for the turn to end before cutting the cost.

He can run `/fast` while Claude is working to turn off fast mode, the configuration that makes supported models up to 2.5x faster at a higher cost per token. The running turn, along with any running subagents or in-process teammates, uses standard speed from its next request to the model.

The version matters here. Before Claude Code v2.1.354, the running turn and its subagents could finish in fast mode, so on an older installation Olu couldn't count on the change reaching work already under way.